**Python SDK: is deleting an External Storage async? Anything to wait on?**

Nothing to wait on, because Anthropic deletes it at once. An External Storage is Anthropic's record of your bucket in Enterprise Frontier Safeguards customer-owned storage (beta), and the Admin API call returns an object with its `id`:

```python
client = anthropic.Anthropic()

deleted = client.beta.organization.external_storage.delete(
    "estrg_01SDCCSbTxrXDpWc1phhtcfK"
)

print(f"id: {deleted.id}")
```

The delete is possible only if no workspace has ever used the record, which means its status is `pending_configuration` or `available`. Your Google Cloud Storage bucket stays in your project afterward, and so do Anthropic's grants.